Claude for iOS subscriptions are purchased through the Apple App Store, and Apple processes the payment. As a result, only Apple can review a refund request for such a plan and issue the refund, which it grants at its own discretion. Claude's Support team has no access to App Store charges and cannot refund them, so the request has to be made to Apple.